**Q: Trends, category comparisons, rankings. Which chart does the data-visualization skill in Anthropic's Data Analyst plugin pick for each?**

**A:** The skill, part of the `data` plugin in anthropics/knowledge-work-plugins, chooses a chart by the data relationship being shown.

- **Trend over time:** a line chart is best. An area chart is the alternative when the data shows cumulative values or composition.
- **Comparison across categories:** a vertical bar chart is best. A horizontal bar chart suits many categories, and a lollipop chart is another option.
- **Ranking:** a horizontal bar chart is best. The alternatives are a dot plot, or a slope chart when comparing two periods.